A university science librarian is writing a one-page guide for researchers who want Claude to draw on compound and drug data. She needs the exact names of the functions available, so that readers can recognise them.

Her guide concerns the ChEMBL Connector, which gives Claude access to the ChEMBL Database, a manually curated resource of bioactive drug-like compounds with quantitative binding and functional data against biological targets. The connector provides six tools, meaning the named functions it makes available to Claude:

```
get_admet
get_bioactivity
compound_search
drug_search
get_mechanism
target_search
```

The names fall into two groups of three, which helps her lay out the page. Those ending in `_search` are `compound_search`, `drug_search` and `target_search`. Those beginning with `get_` are `get_admet`, `get_bioactivity` and `get_mechanism`. All six appear under "Tools" on the "ChEMBL" listing in the Claude marketplace.